**Which content block holds the JSON from a schema-constrained Claude request?**

The last `text` block holds it, provided the response finished normally. After sending a JSON schema in `output_config.format` (structured outputs on the Claude Messages API), inspect `stop_reason` first. A response that stopped for a different reason, such as reaching `max_tokens`, may contain only part of the JSON or none. The value that makes it safe to read is `end_turn`. In Python, with `response` returned by `client.messages.create`:

```python
# Run this only when stop_reason is "end_turn"
json_text = [block.text for block in response.content if block.type == "text"][-1]
```